**The Apps and Tasks tabs in the MCP Inspector web client**

Apps is the MCP Inspector web client tab that renders a tool's UI inside a sandboxed frame, and it is shown when the server exposes MCP App tools. Tasks is the tab for tracking long-running tool calls. Its condition differs between the two protocol eras that the Inspector distinguishes: in the legacy era the server needs `capabilities.tasks`, and in the modern era it needs the tasks extension.